**Artifacts with Claude's file creation turned on**

Artifacts in the Claude apps continue to work when code execution and file creation is enabled. You can still create HTML or React apps, markdown documents, mermaid diagrams and SVGs with the capability on. One exception applies to Personal Finance in Claude: after Claude uses your linked accounts in a chat, it may be unable to publish an artifact there.